**How many bytes is a single 1920x1080 raw frame from a Zoom meeting, and how does that break down?**

It comes to 3,110,400 bytes, which is 1920 * 1080 * 1.5. Raw video from the Zoom Windows Meeting SDK is YUV420 (I420), a format with one brightness plane (Y) and two color planes (U and V). The Y plane is full resolution, so it holds 1920 * 1080 = 2,073,600 bytes. U and V are each 960 * 540 = 518,400 bytes. Adding 2,073,600 and two planes of 518,400 gives the 3,110,400 total. These figures appear in the Zoom plugin's Windows raw video capture guide.